A paid subscription isn't required to create visual work by chatting with Claude. Free users have the feature, as do Pro, Max, Ultra, Team and Enterprise users, and its default state is on. The feature is Claude Design. Anyone looking for its separate, standalone version will not find it running, since that version closed on December 14, 2026.